**Q: I'm in finance. Can I compare per-skill spend with our Cost & Usage API numbers, and should the totals match?**

The figures are directly comparable, but don't expect the totals to match. In the Claude API's Get Skill Usage endpoint (`GET /v1/organizations/analytics/skills`, for Claude Enterprise organizations with a `read:analytics` key), `estimated_overage_spend` takes each member's daily post-discount, pre-credit metered overage spend and allocates it across the skills that member used. That is the same cost basis as your organization's spend reporting and the Cost & Usage API. Spend with no skill attribution is left out, including any day on which a member invoked no skills. Skill rows therefore sum to at most those totals. The field is an estimate and not a billing number.